Setup of Enterprise Frontier Safeguards (EFS, in beta) on Claude Platform on AWS happens in the Claude Console, which is opened from the AWS Console. It has three parts. First, add the cloud resources, meaning storage buckets and encryption keys. Second, turn on EFS for a workspace. Third, check the setup. Planning should come before all three, since some of the choices can't be undone.